Five steps lead from a private equity target's revenue model to a finished deliverable on its customer economics. The analysis begins by determining how the company earns revenue, then works out core metrics, measures them against benchmarks, condenses the results into a revenue quality score and ends with the output. This sequence, headed "Identify Business Model", "Core Metrics", "Benchmarking", "Revenue Quality Score" and "Output", is the workflow of the `unit-economics` skill in Anthropic's private-equity plugin (repository anthropics/financial-services).